**Upgrading to Claude Opus 5.6. What do I read first?**

Start with the Claude Opus 5.6 migration guide in the Claude Platform documentation. It is dedicated to that one model and is meant for developers coming from previous Claude versions. Opus 5.6 isn't bundled with another model the way Claude Fable 5.2 and Claude Mythos 5.2 are, so a single guide is the one to look for. Three other resources support the move: the API overview for detailed specifications, the Models overview for performance comparisons, and the Claude Platform release notes for API updates. Should an issue come up during the migration, you can contact support.